# What Claude Code reports through OpenTelemetry

An organization that wants to track Claude Code usage, costs, and tool activity can have Claude Code export telemetry through OpenTelemetry (OTel). The data leaves in up to three forms. Metrics are time series sent over the standard metrics protocol. Events travel over the logs/events protocol. Distributed traces are an optional third signal.

Export is switched on with `CLAUDE_CODE_ENABLE_TELEMETRY=1`. After that, an exporter selector decides how each signal is delivered. Both selectors below are optional, so a team configures only the ones it needs.

| Variable | Signal | Accepted values |
|---|---|---|
| `OTEL_METRICS_EXPORTER` | Metrics | `otlp`, `prometheus`, `console`, `none` |
| `OTEL_LOGS_EXPORTER` | Events | `otlp`, `console`, `none` |

The two lists differ in one value: `prometheus` is a choice for metrics and isn't among the options for logs.

Two boundaries limit what this configuration covers. The first is the product. These variables describe Claude Code's own telemetry. The Claude API and Managed Agents are treated separately, under the title "OpenTelemetry for the Claude API", and a team that monitors those products should start there.

The second boundary is the process. Claude Code withholds `OTEL_*` environment variables from the subprocesses that it spawns, and these include the Bash tool, hooks, MCP servers, and language servers. Suppose Claude Code runs an application through the Bash tool, and that application carries its own OpenTelemetry instrumentation. It receives neither Claude Code's exporter endpoint nor its headers. For the application to export its own telemetry, the variables have to be set directly in the command that launches it.